A fitness-coaching backend times every Claude call with a small custom Python middleware. Since backup models were added for declined requests, the timings record one call where two were made.

Registration order explains it. The backups come from `BetaRefusalFallbackMiddleware`, the Python form of the beta client-side refusal fallback middleware, which resends a request after `stop_reason: "refusal"`. A retry passes through only the middleware that is registered after this one. The timer was registered earlier, so retries never reach it individually. To measure each attempt, the developer registers the timer after the fallback middleware.

Placement also matters when the app reaches Claude through a cloud platform, such as Amazon Bedrock or Claude Models on Google Cloud. The fallback middleware should be registered on the client, so that it receives the request before the cloud platform's client rewrites it.